A market analyst named Tomás keeps one interactive Claude Code session open all day for research. On an older version, web searching stopped working once the session had made 200 calls, so he got used to starting fresh sessions.

Claude Code 2.1.290 (October 5, 2026) changed this. The interactive session's WebSearch budget, meaning its allowance of web search calls, began refilling over time at 100 calls per hour instead of ending after 200 calls. A long session therefore regains searches as the hours pass.

The environment variable `CLAUDE_CODE_WEB_SEARCH_REFILLS_PER_HOUR` sets the rate, and a value of 0 turns it off. To pick a slower rate of 50, Tomás would launch Claude Code like this:

```
CLAUDE_CODE_WEB_SEARCH_REFILLS_PER_HOUR=50 claude
```

The change was described for interactive sessions.